The EULER for Partner Managers plugin, found in the Claude marketplace, delivers its output as HTML. According to its listing, that HTML is self-contained and is styled with the EULER design system. The plugin is a set of skills for partner-relationship managers, covering Quarterly Business Reviews, pre-meeting partner briefings, a whole-portfolio pulse and approvals triage.